**Changing a domain on a Claude Tag bundle**

Editing a domain that a Claude Tag bundle already has means a POST to that domain's own path, /v1/organizations/claude_tag/bundles/{bundle_id}/domains/{domain_id}. Creating a domain also uses POST, but on the path without {domain_id}. The edit returns a `BetaClaudeTagBundleDomain`. In the Anthropic TypeScript SDK, the beta method for it is `update`, called with the domain's ID first:

```ts
client.beta.organization.claudeTag.bundles.domains.update(domainID, { ...params })
```